**Q: My shell script calls the Claude API with cURL, using my `ant` login. Today `print-credentials` warned that it couldn't renew the token. What now?**

Sign in again, which is the fix for that warning:

```bash
ant auth login
```

Normally renewal needs no action from you. To use an `ant` CLI sign-in with cURL, you add this header to each request:

```bash
-H "Authorization: Bearer $(ant auth print-credentials --access-token)"
```

Every time `ant auth print-credentials` runs, it first renews the access token if the token has expired or is about to. Keeping the command inside each request's header means that check happens for every call your script makes.